**Q: I'm new to all this and would like to try running managed-agent sessions on Daytona with Anthropic's quickstart. What should I have ready before I begin?**

The Daytona demo in the anthropics/claude-quickstarts repository, under `managed-agents/self-hosted-sandboxes/daytona/`, has five prerequisites:

- Python 3.11+.
- A Daytona API key.
- The `ant` CLI, version 2.0 or later, which creates the demo's agent and environment.
- `jq`, which reads their IDs out of `claude-lock.json`.
- Authentication with Anthropic.

That last item can be met in either of two ways. You can run `ant auth login` once, or you can export `ANTHROPIC_API_KEY` in your shell.